On the first morning of a hackathon, a student building a campus-laundry availability bot starts sketching functions for opening pages and clicking buttons. With two days available, that plumbing could take all of them.

The fastest route to an agent on the SDK browser or computer toolset (beta, in Anthropic's Python and TypeScript SDKs) is a provider's driver, ready-made code that operates the browser or desktop. Import the driver class from the provider's package, set it up as that provider's docs describe, and the agent comes to a few lines. In this Python import the provider is made up, so both names must be replaced with a real provider's package and class:

```python
from example_browser_provider import ExampleBrowser  # made-up provider
```

An instance of that class then goes into the tool runner's `tools` list. Browser Use, Browserbase, Daytona and E2B publish drivers for the SDK toolsets.